**Q: In a Claude Code session I typed `/plugin add` followed by a marketplace source. There was no error, just a panel popping up on a tab called Discover. Did my marketplace get added?**

That isn't the command for adding one. `/plugin add <source>` is a spelling Claude Code doesn't have, and its only response is to open the `/plugin` panel on the **Discover** tab. The lack of an error message makes the mistake easy to miss.

To add a marketplace, which is a catalog Claude Code installs plugins from, include the word `marketplace`:

```text
/plugin marketplace add <source>
```

From your shell, the counterpart is `claude plugin marketplace add <source>`.